The team behind a customer support bot for a home appliance retailer wants a backup plan for the times when Claude declines a message. One engineer assumes that any switch to a different model has to be written by hand in their web service, and asks whether the platform offers somewhere else for it to happen.

It does. Claude Platform supports fallback, which means turning to another model when a request is refused. The fallback can happen in either of two places: on the server, or in the SDK. In both cases the job is the same, which is to detect the refused request and fall back to another model. So the support team's design decision is where the switch should take place. Server-side fallback puts it on the server, and SDK fallback puts it in the client library that their service uses.